"What's the weather in San Francisco, California?" a tester types into a new walking-tour app built on Claude. The reply is something like "I'm sorry, but I don't have access to up-to-date weather information." The tester files it as a bug, and Tomasz, the app's developer, has to explain it.

Without tools, Claude has to respond this way, because it knows only its training data and cannot access real-time data. The result frustrates people who need current conditions that Claude could help with if it had them.

Tomasz's fix is tool use, which lets Claude request outside information from his application. He adds details to the prompt about how to retrieve weather data. Claude requests the weather for San Francisco, his server calls a weather API and sends back the conditions, and Claude gives an accurate, current response.